**Q: My Claude Code subagent never makes a to-do list. Do I have to switch that on for subagents separately?**

Look at your main session first. Claude Code's task-tracking tools are `TaskCreate`, `TaskGet`, `TaskUpdate` and `TaskList`, or `TodoWrite` when `CLAUDE_CODE_ENABLE_TASKS=0` is set. A subagent has them only when the main session has them. An in-process agent team teammate also has them when the session does.

Sessions get the tools by default on Opus 4.7, Sonnet 4.6, Haiku 4.5 or an earlier model, and in background or cloud sessions on any model. In other cases they are off until you opt in, for example:

```bash
CLAUDE_CODE_ENABLE_TODO_TOOLS=1 claude
```

Split-pane teammates follow different rules, because each one is a separate Claude Code process.